**`sandbox.credentials.preset` and `sandbox.credentials.allowPlaintextInject`**

`sandbox.credentials.preset` chooses whether the Claude Code sandbox, which isolates Bash commands from the filesystem and network, hides common credential locations such as `~/.ssh` and `~/.aws`. `sandbox.credentials.allowPlaintextInject` lets masked credentials reach plain HTTP services on trusted test networks. Both keys can be set only in user settings (`~/.claude/settings.json`) or managed settings, not in project or local files.